Tomas wrote a Model Context Protocol (MCP) client for a recruiting team. When a server asks two questions at once, his code labels the answers `answer1` and `answer2`, and the server cannot tell which is which.

In the Multi Round-Trip Requests (MRTR) pattern of the MCP 2026-07-28 specification, the client's answers form an `InputResponses` object. It is a map whose keys correspond to the keys of the server's `InputRequests` map, and whose values are the client's result for each request, such as `ElicitResult`, `CreateMessageResult` or `ListRootsResult`. If the server asked under `github_login` and `capital_of_france`, the client replies:

```json
{
  "github_login": {
    "action": "accept",
    "content": { "name": "octocat" }
  },
  "capital_of_france": {
    "role": "assistant",
    "content": { "type": "text", "text": "The capital of France is Paris." },
    "model": "claude-3-sonnet-20240307",
    "stopReason": "endTurn"
  }
}
```

Tomas should reuse the server's keys unchanged.